`tools.agent_toolset_20260401` is one of the tool variants in the `anthropic_beta_agent` data source of the Anthropic Terraform provider, which reads a Managed Agents agent. It has two read-only attributes. The first, `configs`, is an Attributes List. The second, `default_config`, has the type Attributes and holds the resolved default configuration for agent tools.